Renée runs a small chain of bakeries and has noticed that new customers increasingly say an AI assistant pointed them to a shop. She already works in Claude most days and wants a way, from inside Claude, to see how visible her business is in AI-driven search and to work on making it more visible.

The Claude marketplace lists a plugin for this goal: AI Search Visibility by Markifact. Its stated purpose is to measure and improve AI search visibility in Claude. It fits her because it covers both halves of her question, the measuring and the improving. Markifact's listing says that its AI Search Visibility MCP checks how AI assistants answer about a brand. Renée can find the plugin's page at https://claude.com/marketplace/plugins/ai-search-visibility-by-markifact.